# Practice exercises: the Skills API and progressive disclosure

These exercises concern Agent Skills in the Claude API, which extend Claude with specialized expertise. The code uses the Python SDK and assumes that `client` was set up earlier in the script.

**Exercise 1.** Write code that prints the identifier and display name of every Anthropic-managed Skill.

*Answer.* Pass `source="anthropic"` to the list call and loop over `data`:

```python
skills = client.skills.list(source="anthropic")

for skill in skills.data:
    print(f"{skill.id}: {skill.display_name}")
```

The identifiers that come back are `pptx`, `xlsx`, `docx` and `pdf`.

**Exercise 2.** Match each request to a pre-built Skill: (a) analyze a sales spreadsheet, (b) revise a slide deck, (c) generate a PDF brochure, (d) edit a Word proposal.

*Answer.* (a) `xlsx`, the Excel Skill, creates and analyzes spreadsheets. (b) `pptx`, the PowerPoint Skill, creates and edits presentations. (c) `pdf` generates PDF documents. (d) `docx`, the Word Skill, creates and edits documents.

**Exercise 3.** A classmate says that Claude loads every Skill's complete instructions at startup. Is that right?

*Answer.* No. At startup Claude loads each Skill's metadata, its name and description, which is what the list call returns. That is enough to determine which Skills are available. Discovering Skills without yet loading their full instructions is the first level of progressive disclosure.

**Exercise 4.** A brewery wants Claude to apply its in-house recipe-scaling method, which none of the four Skills describes. What is the option?

*Answer.* The team can build a custom Skill containing that domain-specific expertise. The Agent Skills Cookbook shows examples of how to build one.